When a response streams from the Messages API, its content arrives as small incremental updates, and the field inside each update tells a client which kind of content is growing. A piece of JSON input arrives in a field named `partial_json`, and that update is an input JSON delta. A piece of ordinary text arrives in a field named `text`, and that update is a text delta. These were the two content block delta types listed in the evaluation log of Anthropic's Claude Cookbook guide on retrieval augmented generation, dated July 2, 2024, which drew on the Claude documentation then current.